**Q: New to this. When does a Slack workspace first show up in Claude Tag? And we run Enterprise Grid, so does connecting it bring in all of our workspaces?**

A single workspace is set up in Claude Tag, meaning it gets a settings record and an API ID, when an organization owner connects it in claude.ai.

Slack Enterprise Grid works a little differently. After an owner connects a Grid, up to 200 of its workspaces are set up, and that happens shortly afterward rather than at the moment of connection. Allow a little time before expecting them in the Claude Tag API's lists, and on a Grid with more than 200 workspaces don't assume that all were set up. The API is in beta and limited to Claude Enterprise organizations.